**Our Claude Enterprise parent org is enrolled in Centralized Management. A colleague says the Compliance API still gets enabled in claude.ai by the primary owner. True?**

Your colleague is describing the path for organizations that aren't enrolled. There, the primary owner enables the Claude Compliance API on the API settings page in claude.ai (**API** under **Organization settings**).

With the parent organization enrolled in Centralized Management, both the person and the place differ: a parent organization owner enables it on the API keys page of admin.claude.com (`https://admin.claude.com/api-keys`) instead.

On either path, enablement happens at the parent organization level and cascades to every linked organization, meaning the workload organizations beneath the parent. That includes both claude.ai and Claude Console organizations.